Limiting what an agent can reach on the network takes two sets of controls in a self-hosted Claude Managed Agents environment. Traffic leaving your container is restricted only by what you set up, such as VPC or firewall rules, since no default egress limit exists. Those rules do not cover tools that execute server-side. For `web_search` and `web_fetch`, use `enabled` and `allowed_domains` / `blocked_domains` in the agent toolset. The organization-level web settings, found on the Capabilities page of the Console, apply to those two tools as well.